**`pluginRedirects` (Claude Code managed setting)**

`pluginRedirects` is a managed setting that Claude Code gained in version 2.1.352. With it, an organization can move its users from a plugin to a vetted copy of that plugin in a marketplace that the organization manages. The move keeps two things from the original plugin: its enabled state and its non-secret options.